An application that needs to reach a Model Context Protocol (MCP) server does so as an MCP client, and it is not limited to servers written in its own language. A client written in Swift, for instance, can connect to a server written in Go. Building clients that connect to any MCP server is one of the capabilities supported by all ten official MCP SDKs.